A graduate student has been giving Claude web tasks in Cowork, such as reading pages and filling in conference registration forms, and he wants to decide for himself where that browsing happens. The choice exists because Cowork has a built-in browser of its own, which lets Claude do the web part of a task without borrowing the user's Chrome browser. Anthropic's changelog says that users pick which browser Claude uses, and it names the place to do so: Settings > Cowork in the Claude desktop app. The student therefore opens the desktop app, goes to Settings, opens Cowork, and picks the browser that he wants Claude to use.